Halfway through talking over survey design with Claude, a market researcher realizes she also wants a script run against a file of last quarter's responses. She wonders whether she has to abandon the thread and explain everything again somewhere else.

With unified Claude she doesn't. Unified Claude is the combined home for chat and Cowork that Anthropic put into public beta on October 8, 2026 for Team and Enterprise plans. Every conversation there starts as a chat. When a task needs to run code or work with files, Claude continues the same conversation in an Anthropic-managed cloud environment.

For the researcher, the discussion of survey design and the work on the response file belong to one conversation. The condition is that her organization has the beta enabled, since unified Claude is off by default.